**From one total to a breakdown in Claude for Government analytics**

With no splitting options, a usage or cost row is a total over the entire range. Two independent options divide it. A breakdown by member, product, or model comes from `group_by[]`, with the values `actor`, `product`, and `model` in any combination. A breakdown by UTC day or by hour comes from `time_bucket_width`, set to `1d` or `1h`, which also needs `ending_at`. Both belong to the Analytics API, in beta.

```
time_bucket_width=1h&group_by[]=actor&group_by[]=product
```